**When to enable the download button in a slide-deck builder**

A presentation tool lets users ask an agent for slides and then tweak them in chat. The agent runs on a self-hosted Claude Managed Agents server. The front end currently counts the session's files repeatedly and guesses that they're ready when the number stops changing.

The server provides a direct signal: it sends a `session.files_synced` event once it has finished copying a turn's outputs. The button can turn on when that event appears. A turn that changed no outputs, such as a user asking what font slide 3 uses, produces no such event, so the wait needs a time limit, for example 5 minutes.

File events such as `session.files_synced` are in preview and subject to change. A request must include the `self-hosted-files-2026-12-09` beta in the `anthropic-beta` header to use them.